**Which Anthropic plans and invoices include JCT in Japan?**

*I assumed the consumption tax only hits certain Anthropic plans, or maybe only people who sign up after the change. I'm a customer in Japan. Am I exempt?*

That assumption is mistaken. Starting April 1, 2026, the 10% Japanese consumption tax (JCT) is added to all Anthropic plan prices for Japanese customers, so the choice of plan does not decide whether the tax applies. The timing is tied to invoices: JCT applies to all invoices from April 1, 2026 onwards. For budgeting, a Japanese customer should expect the plan price plus 10% on every Anthropic invoice from that date.